The `principal` object in a request to an `oauth_exchange` callback names the caller that created the session on a self-hosted Claude Managed Agents server. Its contents depend on how that caller authenticated. The server API key always produces this:

```json
"principal": {"issuer": "cma", "subject": "server"}
```

A single sign-on caller produces an `issuer` equal to that caller's `issuer_url`, and a `subject` equal to the caller's subject.